A team lead writing an internal runbook noticed that two colleagues got differently shaped output when Claude Code declined to delete a background job with unpushed work.

The layout of the `claude rm` refusal changed in Claude Code v2.1.268. The `kept` line is the one reporting that a background session wasn't deleted. From v2.1.268 it gives the worktree's path, and the commit summary sits on a detail line below it, which reads `The worktree has unpushed commits` when no summary is possible.

Before v2.1.268, the summary appeared on the `kept` line itself. When `claude rm` couldn't summarize the commits, that line read:

```text
worktree has commits that are not pushed anywhere
```

Both wordings have the same cause, so one runbook entry covers them: push the commits to keep them, then run `claude rm <id>` again.